Setting up tooling is the part Ronan dreads. He runs a board-game café and wants a TypeScript script that recommends games by group size, using as few setup commands as he can.

The Anthropic TypeScript SDK is how TypeScript code reaches the Claude API, and npm publishes it as `@anthropic-ai/sdk`. The Claude API quickstart gets a folder ready in four lines: create `claude-quickstart`, initialize it, set its type to `module`, and install the package.

```bash
mkdir claude-quickstart && cd claude-quickstart
npm init -y
npm pkg set type=module
npm install @anthropic-ai/sdk
```

Ronan then creates `quickstart.ts`. Its first line imports the client class, `Anthropic`, from the same package name:

```typescript
import Anthropic from "@anthropic-ai/sdk";

const client = new Anthropic();
```

With his request written underneath, one command executes the file:

```bash
npx tsx quickstart.ts
```